Suppose a developer wants an agent that works on a task autonomously and produces outputs while the application follows its progress through streamed responses. Anthropic's offering for that need is still at the beta stage, and the string that identifies the beta is `managed-agents-2026-04-01`, used as its beta header. The offering is named Claude Managed Agents.